A voice app for car trips reads Claude's reasoning summary aloud, passing each streamed fragment to a speech engine. The engine rejects blank input, and the app reports "no reasoning available" on some trips where a summary would have followed.

Empty fragments are a normal part of streamed thinking in the Claude Messages API. A thinking block that has text can begin with `thinking_delta` events whose `thinking` string is empty. And when the thinking display setting is `"omitted"` or `"updates"` (beta), a block that holds reasoning still streams at least one empty `thinking_delta`, followed by its signature. `"omitted"` is the default on Claude 4.7 and later models and Claude Mythos Preview.

The app should skip empty strings, keep accumulating, and judge whether a block had any text only after `content_block_stop`.